Mei analyzes freight costs and has an idea for her assistant: let Claude write a small program that calls her rate-lookup tool, and also have every lookup held exactly to the tool's schema.

Those are two features of tool use in the Claude Messages API, and as of October 2026 they don't combine. In programmatic tool calling, Claude writes code that calls your tools. In strict tool use, the flag `strict: true` on a tool definition makes the input Claude writes match the tool's `input_schema`. Programmatic tool calling can't use strict tools.

Mei therefore has to choose for the rate-lookup tool. If Claude's code is to call it, the definition goes without `strict: true`, and nothing enforces the schema by default, so her own validator checks the input. If enforcement matters more, she marks the tool strict and keeps it out of programmatic tool calling.